Laying out ideas as a group during a meeting, organizing them, and then getting a summary of the findings can all happen in one Claude artifact. The team arranges its thinking on a shared digital whiteboard and then asks Claude for the summary. Anthropic's name for this artifact type is Claude Whiteboards.